Marta runs a small wedding photography business and spends her evenings moving between a chat window and a separate signing service to get couples' agreements signed. She asks whether the assistant she already talks to could do the signing steps for her.

The SignNow plugin, listed on the Claude marketplace, is built for this. Its listing describes it in one line: "Automate eSignature workflows directly from Claude." An eSignature is an electronic signature on a document, and the workflow is everything around getting it, from sending the request to collecting the signed file. The plugin works through the SignNow MCP server, which links Claude directly to Marta's own SignNow account. Once she has added it with the Add to Claude button on the listing, she can manage the entire eSignature workflow through conversation.